**Q: I'm new as product counsel and want to prepare before running the Product Counsel plugin's setup. What will it ask about our business and our regulators?**

Part 1 of the `cold-start-interview` skill, in the product-legal plugin of Anthropic's anthropics/claude-for-legal repository, has a group of questions headed "What are we?" On the business side, it asks what the company makes, who uses it, and whether the company is consumer, B2B or both. On the regulatory side, it asks whether you are in a regulated industry and under which regimes, which regulators you are "on a first-name basis with," and whether there are active consent decrees or active investigations. Finally, it asks whether the product is international and, if so, which countries matter most for legal calibration.